# Migration note: the loop after moving off `computer_20251124`

A team that is upgrading Claude's computer use tool from `computer_20251124` to the `computer_toolset_20260801` toolset completes the migration steps first. After that, it follows the same implementation guidance as a brand-new integration, centered on the agent loop: the program through which Claude asks for tool actions, the application carries them out, and screenshots or command outputs go back to Claude.

**Check the model.** Claude Opus 4.7, Claude Opus 4.6, Claude Sonnet 4.6 and Claude Opus 4.5 support computer use only through `computer_20251124`, which requires a beta header. The toolset needs no beta header.

**Compare with working code.** Anthropic's reference implementation, `computer-use-demo` in the `anthropics/claude-quickstarts` GitHub repository, keeps its loop in `computer_use_demo/loop.py`, its tools in `computer_use_demo/tools` and its container definition in `Dockerfile`. In its web interface, pick a model that supports the toolset, then select `computer_toolset_20260801` under **Tool Versions** in the sidebar.

**Target shape.** Anthropic's simplified Python loop looks like this, where `TOOLS` declares only the toolset and `process_tool_calls` is a helper that runs Claude's actions in order:

```python
def sampling_loop(model: str, messages: list[MessageParam], max_iterations: int = 10):
    for _ in range(max_iterations):
        response = client.messages.create(
            model=model,
            max_tokens=4096,
            messages=messages,
            tools=TOOLS,
        )
        messages.append({"role": "assistant", "content": response.content})
        tool_results = process_tool_calls(response)
        if not tool_results:
            return messages
        messages.append({"role": "user", "content": tool_results})
    return messages
```

A pass records Claude's reply as an `assistant` message, gathers the results, and sends all of them in one `user` message. An empty result list returns the history at once. Keep the iteration cap during the rewrite: a loop without one could run indefinitely and cause unexpected API costs. Below the cap, the loop finishes when Claude replies without requesting a tool, which marks the task as complete.